A learning coordinator at a logistics firm is building a training plan and sees two Claude Academy courses that look related: "AI Fluency: Framework & Foundations" and "AI capabilities and limitations". She needs to know whether they overlap and whether staff must finish one before the other.

They are companions that cover two sides of working with AI. "AI Fluency: Framework & Foundations" teaches the human competencies of the 4D Framework: Delegation, Description, Discernment and Diligence. "AI capabilities and limitations" teaches the machine properties that those competencies respond to. The courses are designed to be taken in either order, so she can let each employee choose. Someone who has finished AI Fluency will recognize where each property connects to the 4Ds, but completing it first is not required.